**Can we read the Sealed Safety Data that lands in our own bucket?**

*Since the bucket is ours, I figured we could open the stored prompts and responses from our EFS workspace. And is that storage setting skippable?*

Owning the bucket doesn't give you read access to this content. In Enterprise Frontier Safeguards (EFS, in beta on Claude Platform), Sealed Safety Data consists of prompts, responses and model reasoning, all encrypted in Anthropic's format. Your team can't read it, including when it sits in your bucket.

The **Sealed Safety Data storage** setting decides where Anthropic delivers that data. You can't skip it, because the Claude Console won't create an EFS workspace until a bucket is chosen there. Material meant for your team to read, Transcripts and Safety Cases, is controlled by a separate setting, **Safety Case and Transcript storage**.